**Timing of `external_storage.failed` and `external_storage.recovered`**

These two Claude API organization webhook events (beta) follow Anthropic's once-a-day check of customer-owned storage buckets. `external_storage.failed` usually arrives about 15 minutes after the check that fails, and later checks don't send it again while the bucket keeps failing. `external_storage.recovered` usually arrives within minutes of the next daily check that passes. Given the daily schedule, either event can come a day or more after the change in the bucket.